**A consultant is logged out of his other accounts too**

An architecture firm's IT developer adds a lockdown button to an admin dashboard and tests it on a consultant. The consultant complains that he was also logged out of his individual Claude plan and of another client's organization.

That reach is expected with the beta Admin API endpoint `POST /v1/organizations/users/{user_id}/sign_out` for Claude Enterprise. Three of the things it ends belong to the person's account and not to one organization: sign-in sessions, trusted devices (those registered as trusted for sensitive actions), and push-notification registrations. Ending them affects the person's other organizations and any individual plan.

Only the OAuth tokens, held by apps such as Claude Code, are limited to the organization that sends the request.

The developer can put this in the button's confirmation text, along with the fact that the member keeps their seat and role and can sign in again right away.